To keep Claude from seeing or calling a connector or one of its tools for a custom role on a Claude Enterprise plan, choose "Blocked," which hides it. At the other end, if members should have all of a connector's tools and be able to turn off per-call confirmation in their personal approval setting, choose the "Always allow" level. The organization-wide tool policy for the connector remains the ceiling on either grant.